"Percent of total" is a window function pattern in the `sql-queries` skill of the data plugin in Anthropic's knowledge-work-plugins repository. It divides a row's `revenue` by a window sum, meaning a `SUM` followed by an `OVER` clause. An empty `OVER ()` yields the share of the overall total. Adding `PARTITION BY category` yields the share within the row's category.

```sql
-- Percent of total
revenue / SUM(revenue) OVER () as pct_of_total
revenue / SUM(revenue) OVER (PARTITION BY category) as pct_of_category
```